**Q: New admin here. What has to be true before Claude Tag can `curl` a URL or install a package from a channel?**

Claude Tag does channel work in an isolated sandbox, and any network request from it, such as an API call, a `curl` fetch, or a package install, needs its destination host allowed by one of three allow layers:

- **A domain entry**, a hostname in a bundle (a named set of access) that applies to the channel. No credential is attached.
- **A connector** that applies to the channel. Requests matching its allowed websites carry its credential, unless a domain entry takes priority, as one can over a federated connection.
- **The channel's environment**, through its network access setting. No credential is attached.

In an Anthropic-hosted environment, GitHub API requests, git operations, and pages opened with the built-in fetch tool follow other rules.